The user profile IAM actions on Claude Platform on AWS, such as `aws-external-anthropic:CreateUserProfile` and `aws-external-anthropic:ListUserProfiles`, are account-scoped. They share this scope with `ListWorkspaces`. Account-scoped here means that a policy statement whose `Resource` is a workspace ARN (`arn:aws:aws-external-anthropic:{region}:{account-id}:workspace/{workspace-id}`) does not grant them. A statement meant to allow these actions should set `Resource: "*"`.